**If a community Claude plugin stops loading**

A plugin for Claude Code or Claude Cowork may stop loading if it came from the deprecated community marketplace on GitHub. The advised step is to install that plugin again from claude.ai/plugins, which is also the place to look for plugins going forward. This advice comes from the deprecation warning at the top of the README for anthropics/claude-plugins-community, a repository that will be archived and then deleted.